Reading through an agent's output, the developer of a music-playlist curator spots a working access token in plain text. The streaming service's client secret was safely vaulted, so the leak is a surprise.

The agent runs on Claude Managed Agents (beta), where a vault's environment variable credential shows sandbox code only a placeholder and the real secret is substituted in outgoing HTTPS requests. That protection covers the stored secret. Here, a script in the sandbox used the secret to ask the streaming service for a token, and a token fetched that way comes back unredacted.

The exchange belongs in the developer's application. The application fetches the third-party token itself, stores it in the vault, and passes the vault's ID in `vault_ids` when creating the session or deployment. Environment variable credentials are not available with self-hosted sandboxes.